# The parts of the Claude Security workflow that must stay

The sample pull request workflow for the Claude Security plugin for Claude Code, saved as `.github/workflows/claude-security.yml`, marks several lines to keep. The workflow is granted `actions: read`, `contents: read` and `pull-requests: write`.

**The trigger.** It fires on the `pull_request` types `opened`, `synchronize`, `reopened`, `ready_for_review` and `edited`. A draft passes unscanned, which is why `ready_for_review` stays: it causes the scan once the draft is marked ready.

**The condition and the runner.**

```yaml
if: >-
  github.event_name != 'merge_group'
  && (github.actor != 'dependabot[bot]'
  || github.event.pull_request.head.repo.full_name != github.repository)
runs-on: ubuntu-24.04
```

The `if` skips merge queue runs and Dependabot's runs on branches of the repository itself, and a skipped run passes. Scanning in a merge queue is not supported, nor is scanning on push events, so a repository with a queue uncomments the `merge_group:` trigger and the job is skipped there. Only GitHub-hosted Linux runners on GitHub.com work, which excludes GHE.com (data residency) and GitHub Enterprise Server. A pull request from a fork fails the job by default.

**The checkout**, which precedes the scan step `anthropics/claude-plugins-official/plugins/claude-security`, is left as written:

```yaml
- uses: actions/checkout@v5
  with:
    ref: ${{ github.event.pull_request.head.sha }}
    fetch-depth: 0
    persist-credentials: false
```

**The receipt step** comes last:

```yaml
- name: Receipt ${{ steps.claude-security.outputs.receipt }}
  if: always()
  run: "true"
```

Every scan posts one comment review and uploads a small artifact as its receipt. Without this step, "Re-run all jobs" posts the comments again.